Self-hosted environments carry one restriction on memory stores when Managed Agents is used through Claude Platform on AWS: a session on such an environment cannot attach one. The rejection happens at session create. Cloud environments are unaffected, and their sessions attach memory stores as usual. This restriction is among the three Managed Agents differences between Claude Platform on AWS, which Anthropic operates through AWS infrastructure, and the first-party Claude API.